**`base64.b64decode(..., validate=True)` on the Inference hooks secret**

`base64.b64decode` with `validate=True` turns the signing secret into HMAC key bytes in a Python AI security server, the service that verifies and answers Inference hooks requests (Claude Enterprise only). Two guards belong around the call. A `ValueError` signals a misconfigured secret and should reject the request instead of crashing the server. An empty result must be refused as well, since anyone could forge a signature under an empty key.

```python
try:
    key = base64.b64decode(secret.removeprefix("whsec_"), validate=True)
except ValueError:
    return False
if not key:
    return False
```